**Specification: a session store for append-only Claude conversations**

This store serves agents on Claude Fable 5.1 that replay `thinking` blocks to the Claude API. Preserved thinking verifies each block against the conversation before it, so the store treats whatever has been sent as immutable and expresses change by appending.

**R1. Prefix persistence.** The store saves the system prompt and tool text at the first request and returns them unchanged after a restart, a resume or a model switch. Deriving both again causes `system_and_tools_changed` (kind `multiple`), in which the request-diff script `prefix_diff.py` shows a system change and a tools change although the messages match. A connector that lands on request 2 has the same result.

**R2. Session facts.** Values that hold for one session, such as the working directory, are written into the first turn. They are not template inputs for a re-rendered system prompt.

**R3. Instruction changes.** These are appended as `role: "system"` messages. The store rejects a file for a system message unless the developer alone controls that file.

**R4. Withdrawing a tool.** The store appends a `tool_removal` block and leaves the definition in the `tools` array, since deleting it is the `tool_set_changed` break. The executor answers any later call with an ordinary "not available" error.

**R5. Redefining a tool.** With the `inline-tools-2026-09-15` beta enabled, the store appends a `tool_addition` holding the new definition under the existing name. With the beta off, a same-name change has no append-only form, and the caller must supply a new name.

**R6. Model support.** Some models, such as Claude Sonnet 5, reject mid-conversation system messages, `tool_addition` and `tool_removal`. The store omits those messages from that model's requests only, puts instructions and tools still in force in its top-level `system` and `tools`, and keeps the full history.